GitHub Enterprise Cloud with data residency, identified by its `.ghe.com` hostname, is a different product from self-hosted GitHub Enterprise Server (GHES). Code Review for Claude Code, which posts findings as inline comments on pull requests, supports this data residency product as well as GHES. Code Review is offered on Team and Enterprise plans and isn't available to organizations that have zero data retention enabled.